# Decision Guide: Is Your Research Project Constrained Correctly?

This guide follows the warning signs given by the Parameter Fixation Strategy skill in Anthropic's bio-research plugin. In that skill, a project's parameters are its defining choices (system, question, tool, application and so on), and each is either fixed, meaning it must stay, or floating, meaning it could change.

**Suspect too many fixed parameters if:**
- Your project sounds like "Use X to study Y in Z."
- The failure of one assumption brings down everything.
- You care more about HOW than about WHAT.
- You are forcing a match between a technique and an application.

In that case, loosen something. One of the skill's principles is that fixation is "Not Forever": a parameter can be unfixed mid-project when you are stuck.

**Suspect too few or too vague parameters if:**
- Your statement is incredibly broad, along the lines of "impactful work in..."
- You feel paralyzed about where to start.
- The infinite options keep you from committing.
- No next experimental step is clear.

A project like this needs a constraint, and the skill argues that adding one need not cost you innovation. Its historical lesson, citing Illumina, is that the best technologies emerged from working within constraints.

**Consider the project well-constrained if:**
- One parameter is clearly fixed, for a good reason.
- Several paths exist inside that constraint.
- The focused challenge energizes you.
- Alternatives remain should one approach fail.

That last sign ties to another of the skill's principles, "Flexibility = Resilience," which holds that floating parameters provide pivot options.